A Ruby inventory app calls Claude in two places. The search box should give up at the first failure so that shop staff aren't kept waiting, while the overnight stock report should keep trying several more times.

The `max_retries` option in the Anthropic Ruby SDK covers both needs. It sets how many times a failed Claude API request is retried, and its default is 2. Passed to the client, it becomes the default for all requests, and `0` disables retries. Passed in `request_options`, it applies to that one call:

```ruby
anthropic = Anthropic::Client.new(max_retries: 0)

anthropic.messages.create(
  max_tokens: 1024,
  messages: [{role: "user", content: "Summarize today's stock changes."}],
  model: :"claude-opus-5-6",
  request_options: {max_retries: 5}
)
```

Search requests made with this client are attempted once. The report request shown here can be retried up to five times.